Before pointing a veterinary clinic's scheduling agent at Claude Fable 5.2, a contractor rereads the system prompt, finds nothing odd, and calls the review finished. The agent also loads several other text files on every run, and nobody has opened those.

The audit for a move to Claude Fable 5.2 covers six kinds of material: system prompts, skills, agent files, memory files, notes and harness text, meaning text supplied by the code that runs the agent. Any practice in them that was designed for an earlier model should be removed or tested. In Anthropic's testing, some such instructions raised cost, caused side effects or no longer had an effect. Candidates include standing orders to delegate, instructions to think less and cautions whose reason no longer holds. The edits belong in new conversations only, because resuming a stored conversation after changing `system` can fail the prefix check and return a 400 error.